"State this to every agent word for word", added to a system prompt in Claude Managed Agents (beta), tells the agent to pass a rule on to every agent in a dynamic workflow run. A system prompt might contain:

```text
Cite the file name for each claim. State this to every agent word for word.
```

Because the wording is meant to be copied exactly, the result is easy to check: search the workflow for the rule's words, here "Cite the file name for each claim".